A widening gap between checked and total sessions might mean that a self-hosted Claude Managed Agents server has lost access to the model that risk detection uses. Other explanations are sessions that are too large and a check that reached a limit. Since the console gives only a count, for instance **Last checked 6 of 9 sessions**, identifying the affected sessions takes the server log. Four log lines name them: `session left out`, `session not reviewed`, `no usable reply`, and `call failed`.